**The `usage` block in Messages API responses**

`usage` is a block included in every response from Claude's Messages API. It holds the exact token counts you are billed for, a token being a piece of the text that models process. An illustrative Claude Sonnet 5 call with 780 input tokens and 41 output tokens returns:

```json
"usage": {
  "input_tokens": 780,
  "output_tokens": 41
}
```

Billing is by the token, so these counts are the starting point for working out what one call costs.